**"Gateway" in the Auto mode test results table**

The results table of "Test Auto mode checks on one device" sometimes tells an administrator to check a gateway. In Claude Desktop on 3P with the Claude API (`inferenceProvider` set to `anthropic`), that instruction points to the proxy configured with a base URL key. It applies only if the deployment uses such a proxy. The test itself confirms that the provider reviews Claude's actions in Auto mode.